The Claude Managed Agents dispatcher can ask the Kubernetes cluster at start which `agents.x-k8s.io` version to use, provided the claim mode is also set:

```sh
CMA_DISPATCHER_API_VERSION=auto
CMA_DISPATCHER_CLAIM_MODE=direct
```

The alternative is naming a fixed version, either `v1alpha1` or `v1beta1`, and leaving the setting alone gives `v1beta1`. In flag form, `cma-dispatcher` takes this choice through `-api-version`, and the companion setting that `auto` depends on is `-claim-mode`.